**A 503 halfway through**

A museum's staff-security tool receives a 503 while logging out a curator whose account is under investigation. The developer starts designing a table that tracks what may have been undone, fearing a half-finished state.

No bookkeeping is required. On the Claude Enterprise Admin API's beta endpoint `POST /v1/organizations/users/{user_id}/sign_out`, a 503 means that a service the request needs is temporarily unavailable. Whatever the request already ended stays ended, and sending it again ends the rest.

Retrying is safe after a success as well. A request that finds nothing left to end still returns 200. If the curator has gained a session, a trusted device, or an OAuth token since the first call, the second call ends it. The tool can simply resend on 503, using its `write:members` key and the header `anthropic-beta: admin-user-sign-out-2026-10-08`, until a 200 comes back.